Two engineers at a museum are planning a cataloguing helper. A tool on a remote server returns photos of objects, and they have heard that Claude can now view pictures that tools send back. Before writing the project plan, they want to know whether this applies to their setup and how settled the feature is.

Anthropic's Claude changelog entry of December 18, 2026 lists the feature as a beta with the account type API. It is for developers who connect to remote Model Context Protocol (MCP) servers directly from the Messages API, where the MCP connector passes a tool's returned image on to Claude. If the engineers connect that way, they are the intended users, and their plan should record the beta status. They opt in by sending `mcp-client-2026-11-21` as the only MCP beta header.